**An HTTP 403 while fetching a Bundle Target**

A 403 status on a GET request to `/v1/organizations/claude_tag/bundles/{bundle_id}/targets/{target_id}` can come with one of four endpoint-specific codes: `organization_level_scoped_api_key_required`, `compliance_configuration_restricted`, `claude_tag_writes_not_enabled` or `api_key_scope_missing`. The general HTTP errors, which any Claude API method can return, remain possible alongside them. These four codes are listed for Get Bundle Target, part of the beta Claude Tag API.